A designer who codes on the side has just installed the OneSignal plugin in Claude Code and is staring at an empty prompt, unsure whether she needs to memorize commands. Plain requests are enough: she describes what she wants and Claude picks the right skill from the plugin's three, which are setup, credentials and verify. The plugin's listing suggests five prompts to try. For getting started there are "Set up OneSignal in this app" and "Add push notifications to my Expo app". For keys there is "Upload my APNs .p8 key to OneSignal". When something fails, she can ask "Why isn't my Android push delivering?". To check the result, the suggested wording is "Send me a test notification and confirm it arrived".